**`cleanupPeriodDays` in Claude Code**

`cleanupPeriodDays` is the Claude Code setting behind the retention sweep. Claude Code 2.1.117 (April 22, 2026) extended that sweep to three further directories, in addition to what it already covered:

```
~/.claude/tasks/
~/.claude/shell-snapshots/
~/.claude/backups/
```

All three sit under `~/.claude/`, and from that version their contents became subject to the same retention cleanup.